An open-source maintainer named Sven is writing a step that pulls Claude's reply out of a workflow run. He wonders what his code should do if the run's log has no final answer entry.

The Claude Code Base Action runs Claude Code in GitHub Actions and writes a JSON execution log. Its README's example script handles both cases. First it scans the parsed log backwards and takes the last `result` event:

```js
for (let i = executionLog.length - 1; i >= 0; i--) {
  const entry = executionLog[i];
  if (entry?.type === 'result' && typeof entry.result === 'string') {
    review = entry.result;
    break;
  }
}
```

If no result event was written, `review` stays empty and a second backwards loop looks at `assistant` events. It joins their text blocks with newlines and stops at the last assistant message that contains text:

```js
review = entry.message.content
  .filter((block) => block?.type === 'text' && typeof block.text === 'string')
  .map((block) => block.text)
  .join('\n');
```